**A tidied-up project folder breaks sessions from the phone**

Over the weekend Oluwaseun, a freelance web designer, moved a client's site folder to another drive. On Monday a session she started from her phone never came up, and the terminal on her desktop showed `Session failed: working folder not found:` with the old path in quotes.

That terminal runs `claude remote-control`, the server form of Claude Code's Remote Control, which serves local sessions to claude.ai/code and the Claude mobile app. In v2.1.318 and later, this message means a session couldn't start because no folder exists at the quoted path. The fix depends on the server's state:

- **Still running:** restore the folder and start the session again, or stop the server.
- **Already exited:** from a folder that exists, run:

```bash
claude remote-control
```